**Measuring plugin use and artifact creation in a Claude Platform organization**

Artifact-creation activity for a given day, separated by MIME type, is available from the Claude Platform Organization API at `GET /v1/organizations/analytics/artifacts`; the endpoint's name is Get Artifact Activity. To learn instead how plugins were used on a given day, covering both installs and invocations for each plugin, a caller sends `GET /v1/organizations/analytics/plugins` and pages through the results. That endpoint is Get Plugin Usage.